A hook in a Claude Code mod is a JavaScript or TypeScript handler that Claude Code calls when an event fires, and it has three options. It can observe the event and let it continue unchanged, rewrite the event before it continues, or answer the event itself so the usual behavior doesn't run, as in refusing a command. This `tool.call` hook observes: it counts each tool call and passes the event along untouched with `next(e)`.

```javascript
let calls = 0

export function register(on) {
  on('tool.call', async ($, e, next) => {
    calls += 1
    $.ui.invalidate('ui.render')
    return next(e)
  })
}
```